A developer collects skills and custom commands for Claude Code from teammates and plugins. Some contain embedded terminal commands that run as part of the skill, and he has been deleting those lines by hand.

The Boolean setting `disableSkillShellExecution` handles them together. It turns off inline shell execution, meaning the `` !`...` `` form and ` ```! ` blocks, in skills and custom commands from user, project, plugin, synced or additional-directory sources. It is unset by default, so inline shell can run.

```json
{
  "disableSkillShellExecution": true
}
```

When the value is `true`, Claude Code replaces each such command with `[shell command execution disabled by policy]` instead of running it. Two groups are exceptions: bundled skills and skills deployed through managed settings are unaffected and can still run inline shell.